**`anthropic/maxResultSizeChars` for MCP tool results in Claude Code**

`anthropic/maxResultSizeChars` is an annotation key, placed under `_meta`, that Claude Code began supporting in version 2.1.91. It acts as an override for MCP tool result persistence and goes up to 500K. With it, larger results such as database schemas can pass through without truncation. The annotation is written as:

```
_meta["anthropic/maxResultSizeChars"]
```